**I'm guessing YMCA South Australia's leadership chose Claude for Nonprofits top-down and then told staff to use it. Correct?**

The order was the reverse. As Anthropic's case study tells it, adoption started organically: one team member at YMCA South Australia began using Claude personally, its value became clear quickly, and the use cases expanded from there.

The later move to Claude for Nonprofits was a commitment to consolidate the organization on a single tool. That reduced overhead for security, compliance and billing, and it created a cohort of users who were learning together.